An archivist at a city museum has twenty candidate catalogue entries for every visitor question and wants Claude to choose among them. Her first attempt pastes each entry in full with no labels, which leaves Claude no simple way to say which ones it picked.

The Claude Cookbook guide "Retrieval augmented generation" (July 2, 2024) handles this in its Python function `rerank_results(query, results, k=5)`. Reranking means having Claude reorder search results by relevance. The function shows Claude the query and only the summary of each retrieved document, prefixed with an index number in square brackets:

```python
summaries = []
for i, result in enumerate(results):
    summary = f"[{i}] Document Summary: {result['metadata']['summary']}"
    summaries.append(summary)
joined_summaries = "\n\n".join(summaries)
```

Blank lines separate the entries, and `joined_summaries` goes inside `<documents>` tags in the prompt sent to `claude-haiku-5-5`. Each of her records needs a `summary` in its `metadata` for this code to run.